Block-level `cache_control` and top-level `cache_control:` are the manual and automatic forms of prompt cache placement in the Anthropic Ruby SDK. With the manual form, the developer picks the block and writes the marker inside it. With the automatic form, the marker is an argument of `messages.create` and is placed on the last cacheable block of the Claude API request.

```ruby
# Manual: inside a chosen block
system_blocks = [
  { type: "text", text: long_system_prompt, cache_control: { type: "ephemeral" } }
]

# Automatic: argument of messages.create
client.messages.create(
  model: :"claude-opus-5-6",
  max_tokens: 16000,
  cache_control: { type: "ephemeral" },
  messages: messages
)
```